# Preflight Checklist: A 200K-Token Generation Job on Claude Sonnet 5

Suppose that one response must contain a generated test-data file of about 200K tokens. Work through these checks before submitting it to Claude Sonnet 5 (`claude-sonnet-5`).

**1. Is the job on the right API?** The synchronous Messages API caps Claude Sonnet 5 output at 128K tokens, which is too small here. The Message Batches API can go to 300K tokens.

**2. Is the beta header present?** The higher ceiling is a beta and depends on the `output-300k-2026-03-24` beta header.

**3. Does the chosen model support the header?** Check again whenever the model changes. The supported models are:

- Opus: Claude Opus 4.6, 4.7, 4.8, 5, and 5.5
- Sonnet: Claude Sonnet 4.6, 5, and 5.5
- Haiku: Claude Haiku 5.5

**4. Has the cost been estimated at batch rates?** Claude Sonnet 5 charges $2 per million input tokens and $10 per million output tokens, and the Batch API halves both. At the resulting $5 per million, 200K output tokens cost $1, compared with $2 at the base rate. Prompt caching has its own Claude Sonnet 5 prices per million tokens: $2.50 for a 5-minute write, $4 for a 1-hour write, and $0.20 for a read.

**5. Is a migration pending?** Claude Sonnet 5 remains usable, but it is a legacy model, and developers should consider moving to the current Sonnet, Claude Sonnet 5.6. A migration guide explains what changes between them. Claude Sonnet 5.6 does not appear in the list under check 3, so confirm its output limit for batches before switching this particular job.